A developer building a lobby tablet app for a coworking space needs a button that marks an invited guest as arrived. His first guess is to edit the invitation record.

The Zoom Rooms API has a dedicated operation for this. The Zoom plugin's Rooms reference (`rooms.md` in anthropics/knowledge-work-plugins) lists it under the Visitor Management tag with the summary "Check in a visitor" and the operation ID `checkinVisitor`:

```
POST /visitor/invitation/{invitationId}/checkin
```

The path is built on the invitation, so the app needs the visitor's invitation ID in place of `{invitationId}`, and it sends the request under the base URL `https://api.zoom.us/v2`. This call is separate from `PATCH /visitor/invitation/{invitationId}`, which updates an invitation. It is also separate from `POST /workspaces/events`, which checks in or out of a workspace reservation.